**I reuse a 400K-token prompt prefix on Claude Mythos 5.1 all day. In dollars, what does caching it look like compared with sending it fresh?**

Prompt caching on Claude Mythos 5.1 has three rates per million tokens (MTok): $12.50 for a 5-minute cache write, $20 for a 1-hour cache write, and $0.25 for a cache read. The read rate equals 2.5% of the model's $10 base input price.

For 400K tokens, regular input costs $4.00. Writing them to the cache costs $5.00 at the 5-minute rate or $8.00 at the 1-hour rate, and reading them from the cache costs $0.10. The 2.5% figure doesn't hold for every Claude model, since cache read pricing differs by model.